**Timeline: how Notability Learn developed**

Notability Learn is the Claude-powered study layer of the note-taking app Notability. The dates and figures here come from Anthropic's customer story on the company.

**Back-to-school 2024.** The first version of Learn shipped after two months of work and anchored Notability's back-to-school release. Chief Product Officer Marc Provost attributed part of the smooth integration to the fact that "we used Claude itself to improve our prompts and fix issues."

**Later updates.** Further features arrived in updates timed to new Claude releases: live Smart Notes (real-time summaries of audio recordings), new quiz types, summaries and takeaways. From Learn's early releases onward, as Notability moved to newer Claude models, user reports of problem content dropped from 33 per 10,000 questions to roughly 18, about 45% lower.

**The year before the story.** Students answered 220 million Learn quiz questions, about 600,000 a day, each drawn directly from a student's own notes. Smart Notes summaries were viewed more than 1 million times.

**April 2026.** Roughly 273,000 students answered a study question in that month alone. In an April 2026 cohort, 85% of Learn users came back the following week against a 58% baseline, and 57% were still active at week eight versus 37% of all Notability users. Senior Engineer Matt Todd noted that students who choose Learn are already more motivated than the average note-opener.

**In progress.** At the time of the story, the team was building a study flow with three pillars: memorizing with spaced-repetition flashcard decks, practicing with multiple-choice quizzes, and testing in an exam mode that combines several question types. It was also exploring a chat over a user's note library.